**Europe or Canada first?**

Léa edits a technology newsletter with readers in Lyon and Montréal. She is writing a look back at 2024 and cannot remember which group of readers got Anthropic's assistant first, or whether both launches fell in the same month.

The products in question are Claude.ai and the Claude iOS app. Anthropic launched them in Europe first, in May 2024. The Canadian launch of Claude.ai and the iOS app followed in June 2024. Léa's piece should therefore place Europe ahead of Canada and assign each region its own month: May 2024 for her readers in Lyon, and June 2024 for those in Montréal.